**Why clinic deadline warnings need a command**

At 14, 7, 3 and 1 days, a deadline reaches a default warning threshold in the legal-clinic plugin from the repository anthropics/claude-for-legal, but nothing appears until someone runs a command. The plugin lacks any scheduled or agent behavior, so a student or supervisor sees a warning only by invoking `/deadlines`, or by invoking `/status`, which passes deadline checks to the same skill. A clinic's own warning days are set in `~/.claude/plugins/config/claude-for-legal/legal-clinic/CLAUDE.md`. These thresholds make up the warning cadence of the `/deadlines` skill.